**C# dev here. `Connections.RefreshConnection()` started throwing for one tenant last week and never stopped. How do I see what originally happened?**

Look at that customer's stored record. In Anthropic's refresh sample for Linked billing (Claude Platform OAuth, beta), the C# function throws `RefreshOnHoldException` when a refresh token must not be sent again, and it throws on every later call for that customer too. The record keeps `OnHold` and `HoldReason`, so you can tell afterward why the hold was set.

Names vary by language. Python has `refresh_connection()`, `on_hold` and `hold_reason`. TypeScript, Go, Java and PHP have `refreshConnection()`. Java and PHP also throw `RefreshOnHoldException`, while the others use `RefreshOnHoldError`. The fields are `onHold`/`holdReason` in TypeScript, Java and PHP, and `OnHold`/`HoldReason` in Go.